Someone who connects Slack or Drive to Claude Cowork, types a question and reads the answer is using the product as a chat Q&A. A typical request is a summary of what was decided in a Slack channel that week. In the maturity model from Anthropic's guide "Deploying Claude across your organization," this pattern of use is Level 0, the first of five levels that go up to Level 4.